**`output_config.task_budget` (task budgets)**

`output_config.task_budget` is the Claude Messages API parameter behind the task budgets feature. It sets a token budget whose scope is a full agentic loop, meaning the whole series of steps that an agent takes on a task. The budget is advisory. The dotted name indicates a `task_budget` field inside the request's `output_config` object.